Some organizations running Claude Desktop on an LLM gateway turned off the provider's Auto mode review so that session details stayed away from their model provider. Restoring the review means those details go to the gateway and the provider. The restoration happens after the Auto mode test passes, and it has two parts: a configuration change, followed by users quitting Claude Desktop, reopening it, and starting new sessions. The change is to replace `false` with `true` wherever `inferenceGatewayAutoModeServerChecks`, shown as **Server-side Auto mode checks**, was disabled.